The PSR (project security review) web application was one of the first security automations built by Anthropic's security team, according to Deputy CISO Jason Clinton's July 21, 2026 article. It was a simple application powered by Claude Opus. It ingested a project design document and analyzed it against the MITRE ATT&CK framework, identifying potential vulnerabilities and suggesting mitigations for them.